**Which event tells me a workspace got hooked up to our own bucket, and what changes after that?**

The event is `platform_workspace_external_storage_attached`, returned by the Claude Compliance API at `GET /v1/compliance/activities`. It records that External Storage was attached to a workspace. Two string fields identify the pair: `external_storage_id`, the tagged ID of the External Storage, and `workspace_id`, the workspace it was attached to.

The change concerns retained data. Once the attach takes effect, the prompts and completions that Anthropic retains from that workspace go to the storage's bucket. Note the condition: the routing starts when the attach takes effect. To list only these events, pass the type in the `activity_types[]` query parameter.